**Q: We standardized on `claude-sonnet-5-5`. Is fallback credit only for Opus and larger models?**

No, `claude-sonnet-5-5` is on the supported list. Fallback credit is a beta feature of Claude Platform in which a refused request can return a token that a retry on a fallback model redeems. You turn it on with a beta header:

```text
anthropic-beta: fallback-credit-2026-07-01
```

The supported models, by family:

- Fable: `claude-fable-5-2`, `claude-fable-5-1`, `claude-fable-5`
- Mythos: `claude-mythos-5-2`, `claude-mythos-5-1`
- Opus: `claude-opus-5-6`, `claude-opus-5-5`, `claude-opus-5`
- Sonnet: `claude-sonnet-5-6`, `claude-sonnet-5-5`

Support for the feature doesn't make a model a valid retry target for every refusal. The retry still has to use a permitted fallback model for that particular refusal.